Transcripts saved by a tabletop-game storyteller app sometimes begin partway through the opening scene. The app runs on Claude Managed Agents, and its TypeScript code sends the player's first message and only afterwards subscribes to the session's events.

That order is a race. The agent can process the kickoff event and emit its first events before any consumer is attached to the session's server-sent event (SSE) stream, and those events are missed. The fix is to always open the stream first and send second:

```ts
const stream = await client.beta.sessions.events.stream(session.id)
await client.beta.sessions.events.send(session.id, {
  events: [{ type: 'user.message', content: [{ type: 'text', text: 'Begin the quest' }] }],
})
for await (const event of stream) { /* ... */ }
```

Because the stream exists before the `user.message` goes out, the consumer is attached by the time the agent starts emitting, and the opening scene reaches the transcript.